"I clicked branch and nothing happened," a tester tells Mei, who maintains a desktop research app. A new row appeared in the history list, but no reply ever came back, and Mei suspects a crashed process.

Nothing crashed. In the Claude Agent SDK for Python (`claude-agent-sdk` v0.1.51 or later), `fork_session()` copies a conversation into a new transcript file and returns its ID. It does not run the agent, so the fork is only a file on disk. To make it a live conversation, Mei passes the fork's ID to `ClaudeAgentOptions.resume` and calls `query()`. The agent then loads the forked history and carries on from where it ends.

```python
options = ClaudeAgentOptions(cwd=PROJECT_DIR, resume=fork.session_id)

async for msg in query(prompt=user_text, options=options):
    if isinstance(msg, ResultMessage):
        print(msg.result)
```

Her branch button therefore needs two steps: create the fork, then resume it when the user sends the next prompt.